Why would a paused code execution call still come back with complete fetch results when the request asked to leave them out? The Claude API keeps them so that the application can pass them back in its next request. Direct web fetch calls, made outside code execution, get identical treatment and are always returned whole. These are the cases that the web fetch tool's `response_inclusion` parameter (`web_fetch_20260318` or later) never trims, whichever value it holds.